Generation workflows, marketing creative, product motion, and packaging design are the four kinds of work that one Claude marketplace plugin names in its description. Someone looking for skills in those areas would find them under Krea, which packages Krea AI skills for use in Claude. Its listing sits at the address claude.com/marketplace/plugins/krea.